Marcus administers Claude Code for a logistics company. One developer's sessions behave as though the organization's centrally delivered configuration never arrived, and Marcus has been guessing at the cause over chat.

The place to look is the diagnostics for server-managed settings, added in Claude Code 2.1.248 (August 27, 2026). When those settings fail to load, Claude Code shows a warning at startup. The `/doctor` and `/status` commands also carry a line that explains either the load failure or the reason the settings weren't fetched at all. The reasons given for not fetching are a Bedrock, Vertex or third-party provider, or a custom `ANTHROPIC_BASE_URL`.

Marcus asks the developer to run `/status` or `/doctor` and send him that line. If it points to a custom `ANTHROPIC_BASE_URL`, he knows the settings were skipped and did not fail while loading.